**Q: I've seen plenty of vague claims about AI improving detection. What numbers has Doppel reported for its email accuracy with Claude?**

Doppel, the social engineering defense platform, reported two figures as of December 2026. Accuracy on its sealed holdout set, a collection of examples that models are never tuned against, had risen from about 90% to 97% in the last month. Benign email flagged as malicious had fallen by about 68%. That drop in false alarms came with no dip in malicious recall, the share of truly malicious emails that get caught. Both results appear in Anthropic's case study on Doppel's Claude-powered self-healing detection system.